To learn which roles are attached to each Claude Enterprise group, read the group's `role_ids`, a list of `rbac_role_`-prefixed IDs. Beside it sit `type: "rbac_group"`, the `rbac_group_`-prefixed `id`, `name`, `source_type`, `created_at` and `updated_at`. These group objects fill the `data` array, accompanied at the top level by `has_more` and `next_page`, in the response to the Admin API's `GET /v1/organizations/rbac_groups`.